With `read:compliance_org_data` selected and the Compliance API on, an Enterprise Admin API key reads organization-level information: security posture, effective settings, and organization metadata, meaning names, types, roles, and groups. The scope additionally lets the key call every `GET` endpoint of the Plugins API and every `GET` endpoint of the Connectors API, with the Connectors access in beta.